Session responses in Claude Managed Agents carry `async_tools`, which reports whether the session's agent can keep working while tool calls run. Check it whenever your code handles a session that something else created, because async tools change how a client must answer calls. One exception applies: a self-hosted Claude Managed Agents server leaves the field out. Against such a server, reading `async_tools` throws an error in the Java, C# and PHP SDKs.